When a single workspace or channel needs a GitHub repository for Claude Tag, you can skip the GitHub page in admin settings and work from that place instead. The choice is made on a **Repositories** tab and confirmed with **Add**. You reach that tab by clicking **Add** under **Claude's access** and selecting **Repository** on the workspace's or channel's own page, which opens from the **Channels** tab.